Olu's nightly job removes retired groups from a Claude Enterprise organization. To confirm each removal he has been comparing group lists by hand the next morning, and he would like the job to log the outcome by itself.

The reply from the Claude API's Delete RBAC Group endpoint (`DELETE /v1/organizations/rbac_groups/{rbac_group_id}`, Claude Enterprise organizations only) already gives him the confirmation. A successful call comes back with HTTP 200 and a `DeletedRBACGroup` object with three fields:

```json
{
  "id": "rbac_group_012rppKaSVsmTo6NqRDXQXNF",
  "rbac_group_id": "rbac_group_012rppKaSVsmTo6NqRDXQXNF",
  "type": "rbac_group_deleted"
}
```

The `type` field is always `"rbac_group_deleted"` for RBAC Groups, so the job can check the status code and that value, then write the group's ID to its log. For the ID, Olu reads `rbac_group_id`, since `id` is deprecated and carries the same value.